A fitness app team wants its pull request bot to flag risky edits to the file that describes Claude's Slack settings. Which diffs deserve a warning label?

Syncing Claude Tag settings from version control can end running sessions or let Claude answer where it didn't before. Three changes are worth checking ahead of each run against the Claude Tag API (beta, Claude Enterprise organizations only):

- A changed guest policy, the setting for what Claude does while a Slack guest is present, can end running sessions.
- A stored `false` that gets cleared can turn Claude on.
- A guest policy of `restrict` that gets cleared can let Claude answer while a guest is in the channel.

A sync clears settings that the configuration doesn't declare, so the bot should inspect deleted lines as closely as edited ones.